Summaries of tech news and financial analysis call for different levels of rigor, so one generic research agent will not serve every domain equally. A developer may want particular standards, certain preferred sources, a set citation style such as markdown links grouped under a closing "Sources:" heading, or a fixed output structure. With the Claude Agent SDK, these requirements belong in the system prompt, which Python code sets through the `system_prompt` option of `ClaudeAgentOptions`.